**Optional members, `configs`, and browser toolset token count**

`browser_toolset_20260801`, the Claude API's browser use toolset, has 27 member tools by default and four optional ones. Turning on all four optional members adds about 880 input tokens to the definition overhead, which is about 6,600 tokens with the default members. The `configs` field on the toolset entry works in the other direction as well: disabling members through it lowers the number of input tokens the declaration adds to a request.